**Q: We want to host an MCP server that people reach over the network. Which transport handles that, and how do callers authenticate? A colleague says OAuth is the only thing allowed.**

Use the Streamable HTTP transport, the Model Context Protocol (MCP) mechanism that enables communication with remote servers. Client-to-server messages travel as HTTP POST requests, and Server-Sent Events are available as an option for streaming.

Your colleague has overstated it. Streamable HTTP supports standard HTTP authentication methods, including bearer tokens, API keys and custom headers. OAuth comes in as a recommendation: MCP recommends using OAuth to obtain authentication tokens. The official Sentry MCP server is an example of this setup's transport, since it runs on the Sentry platform and uses Streamable HTTP.